**Q: Am I right that the Small Business plugin's inbox-manager brings permit renewals and legal notices straight to me, and even catches promises I made by email?**

Yes, its triage rules send all three kinds of item to "Needs you," the bucket for mail the owner must personally act on. In Anthropic's Small Business plugin, the inbox-manager skill counts permits, insurance renewals, tax notices and bid due dates as hard deadlines. Contracts, lien notices, agency letters and subpoenas fall under legal or regulatory items. A promise counts once it comes due: the example given is an owner who said "I'll get you a number Wednesday" when the day is now Wednesday.